`MessageParam::user` in the Anthropic Rust SDK accepts an array of content blocks, which is how a question about a Files API upload is composed. The array holds a file block and a text block. The file block comes from `DocumentBlockParam::from_file_id` and is converted with `.into()`, while the text comes from `ContentBlockParam::text`. The variable `file` is the upload result.

```rust
let question = MessageParam::user([
    DocumentBlockParam::from_file_id(&file.id).into(),
    ContentBlockParam::text("Summarize this report."),
]);
```